ALCOA+ is the set of principles that data integrity should meet in systems regulated under Good Practice (GxP) expectations, according to Anthropic's Enterprise AI Transformation Guide for Life Sciences. The guide says that meeting ALCOA+ keeps records attributable, legible, contemporaneous, original and accurate. It lists this requirement with validation and audit trails as something to build for from the start.